Accepting the zero data retention (ZDR) terms for an Amazon Bedrock setup can also turn on ZDR in your Claude Platform workspaces, namely all of those that lack 30-day retention. This happens under two conditions together: the Anthropic organization used for the setup serves your customers on Claude Platform too, and it has Legacy ZDR. When both hold, the Claude Platform traffic has to be separated before the admin accepts.